What limits the church data Claude can see when it is linked to Planning Center? The limit is the set of permissions held by the person who connected. Because every user signs in through an account of their own, Claude's view extends only as far as that account's permissions do. This is how the Claude marketplace listing named Planning Center describes access.